`is_allowed` is the helper behind Anthropic's example URL policy, the check on `navigate` URLs for Claude's beta browser toolset in Python. It is not a production policy. It accepts `about:blank`, adds `https://` when no scheme is present, and swaps `\` for `/`, since browsers read them alike in web URLs. Unparseable URLs fail. Otherwise only `http` or `https` URLs pass, on a listed host or one ending in `.` plus it.

```python
import re
from urllib.parse import urlsplit

ALLOWED_HOSTS = ("example.com", "iana.org")
SCHEME_PREFIX = re.compile(r"[a-z][a-z0-9+.-]*:", re.IGNORECASE)

def is_allowed(url: str) -> bool:
    if url.lower() == "about:blank":
        return True
    with_scheme = url if SCHEME_PREFIX.match(url) else f"https://{url}"
    try:
        parts = urlsplit(with_scheme.replace("\\", "/"))
    except ValueError:
        return False
    host = parts.hostname or ""
    listed = any(host == name or host.endswith(f".{name}") for name in ALLOWED_HOSTS)
    return parts.scheme in ("http", "https") and listed
```